Anthropic's curriculum for Claude's Chat sorts features into three durability levels, where durability is how long a feature affects your interactions. Basic covers iteration, model selection, file uploads and web search, and is taught by showing, then letting people explore with their own tasks. Middle covers Artifacts, thinking and effort, and connectors. Trainers pair creation with format specification and position higher effort as "when you want Claude to think harder." Lasting covers Projects, custom instructions and memory, taught by showing how a well-set-up Project changes every conversation in it.